Compliance API keys for a Claude Enterprise organization are created on the Organization settings > API page by clicking "+Create key" under Keys. These keys give access to the API that pulls activity feed events, chat data, and file content. An Owner can create keys, but they are limited to that Owner's own organization. Keys covering every linked organization come from a parent Owner at admin.claude.com > API keys, when the parent is enrolled in Centralized Management.